**Q: We rebuild overnight. How does `data-consolidate` remember which key fixes we've already said yes to?**

The Claude for Manufacturing skill saves each approved rule to the `### Approved normalizations` list in the plant's profile, kept where the plant's memory lives per `../../shared/replies.md`, and the reply says that it was saved. A normalization is a rule that makes two spellings of a key match. Each entry records the rule, both spellings, who said yes and the date. Every later run applies the rules on that list and only those. The list exists because an overnight run rebuilds the dataset, and without it every night would re-propose the same fixes.